**I'm on the Go SDK. Is the session budget a float in dollars, and is it a hard ceiling?**

**Answer:** Neither. In Claude Managed Agents (beta), the budget amount is a string containing a whole number of US cents, so `"125"` means $1.25 USD and `"500"` means $5. You set it when you create the session. The field name depends on the language:

| Language | Field |
| --- | --- |
| C#, Go | `MaxListCost.Amount` |
| Java, PHP | `maxListCost.amount` |
| Others | `max_list_cost.amount` |

The cap counts spend at public list prices. Final spend can land above it, because requests already in progress when the cap is reached can complete, and their tool calls still run.